**What's the catch with putting a cheap model in charge and letting it consult an advisor?**

The pattern suits a Claude workload made up mostly of routine cases with a few hard ones. A cheaper model acts as the driver, handling the work, and it has the advisor tool available to consult on the difficult cases. The catch lies in deciding when that consult happens. If you have a cheap signal that marks a case as hard, you can gate the consult on it. Without such a signal, the driver is left to spot the hard cases itself, which is the situation to watch out for. Multi-model architectures are a cost-for-intelligence tradeoff, so validate this setup against an eval before adopting it.